A translation-memory startup prefixes its pipeline's plugins with `auto-` and wants a weekly job to delete stale ones by that prefix. A name says nothing reliable about who made a plugin.

The Claude Enterprise Plugins API inventory includes plugins that members or administrators add in claude.ai. A delete removes them permanently, along with any versions other people added. Check `created_by` instead, which must look like this, with one of the pipeline's own key IDs:

```json
{ "type": "api_actor", "api_key_id": "apikey_01Nq9vN6rT2zH7uW4bX5mR8s" }
```

Apply the test to the plugin and to each version, on every page of the versions list. The Python SDK pages automatically:

```python
client = anthropic.Anthropic()

versions = client.organization.plugins.versions.list(
    "plugin_01Hq3vX8kZcN2mB7pR4tY9wL", limit=50
)
for version in versions:
    print(f"{version.id}: {version.created_by}")
```

Any other value, `null` included, on the plugin or on a single version means the job must not delete automatically.